**GitLab, merge requests target `develop`. How do I tell `/ship` the base?**

Pass the remote and branch as an argument:

```
/ship origin/develop
```

On GitLab, Bitbucket, and Azure DevOps, a remote and branch such as `origin/develop` names the base branch for Claude Code's `/ship` and `/steward` commands. GitLab's merge request is what these commands treat as the pull request. Type it from a branch other than the repository's default branch. If your watch, Claude's ongoing work on the pull request's checks and comments, ends and you restart it with `/steward`, include the base branch again, as in `/steward origin/develop`.